**No configuration error at startup. Does that prove my upload and download folders don't overlap?**

*Our container image symlinks a few paths to a shared volume.*

It doesn't, and your symlinks are the reason. The file policy shipped with the Claude SDKs' beta browser toolset (`BetaLocalFilePolicy` in Python, `BetaNodeFilePolicy` in TypeScript) raises a configuration error in three cases: the download directory is an upload root, sits inside one, or contains one. That check can miss a symlink.

Trace where each link on your volume really points. If `/task/downloads` leads to the same place as `/task/uploads`, or one ends up nested in the other, fix the layout yourself. Keeping the two apart when symlinks are involved is the developer's responsibility.